Saving a snapshot of the final report before cleanup, keeping the stats callback light so that the UI thread is not blocked, and managing the stream lifecycle explicitly with `releaseMediaStream` are three habits advised for code that uses the Zoom Probe SDK. They make up the event and state handling check in the Probe SDK 5-Minute Preflight Runbook, part of the partner-built Zoom plugin in Anthropic's knowledge-work-plugins GitHub repository.